An offline sandbox blocks both `pip index versions anthropic` and the PyPI JSON request, leaving no way to confirm which 1.x releases of the Claude API's Python SDK exist. The upgrade from 0.x can continue anyway, provided the resulting pin is listed as unverified. The requirement to write for the `anthropic` package in that situation is the range `>=1,<2`.